**Memo for a budget owner: the three prices in Claude API prompt caching**

Caching replaces one input price with three: a premium to write a prompt prefix into the cache, a discount to read it back, and the base price for anything uncached.

*Writes.* The premium depends on the TTL, the time an entry lives, which the developer sets on the marker:

```json
"cache_control": {"type": "ephemeral"}              // default, 5 minutes: writes cost 1.25x base
"cache_control": {"type": "ephemeral", "ttl": "1h"} // 1 hour: writes cost 2x base
```

The longer TTL keeps entries alive through quiet stretches in bursty traffic. Its doubled write cost takes more reads to recover.

*Reads.* No single figure covers all models, so forecast per model:

| Model | Multiple of base input | Price per MTok | One read of 200K cached tokens |
|---|---|---|---|
| Claude Fable 5.2, Mythos 5.2 | 0.025× | $0.20 | $0.04 |
| Claude Fable 5.1, Mythos 5.1 | 0.025× | $0.25 | $0.05 |
| Claude Opus 5.6, Opus 5.5 | 0.05× | $0.20 | $0.04 |
| Claude Sonnet 5.6, Sonnet 5.5 | 0.05× | $0.10 | $0.02 |

Other models read at about 0.1× their base input price.

*Break-even.* Take a model with reads near 0.1×. Under the 5-minute TTL, a write and one read total 1.35× against 2× for two uncached requests, so the second request already repays the premium. Under the 1-hour TTL, a write and one read total 2.1×, still above 2×. It takes at least a third request: 2× + 0.2× = 2.2× against 3× uncached. On the models in the table, the cheaper reads shift these break-evens proportionally.